The Chamelio connector, listed on the Claude marketplace, gives Claude three broad abilities inside Chamelio, a platform for in-house legal teams. Claude can search the team's contract repository. It can also track legal requests and start new ones. When a question is complex, Claude can pass it along to Chamelio's AI legal agent.